**Who accepts a reschedule, and who confirms a diagnosis**

Accepting or rejecting a proposed reschedule is the scheduler's call; the morning report only drafts the move. A breakdown diagnosis folded into the same report reads as advisory, and only a contract stating that a technician confirmed it lifts that label. No root cause, reserved capacity or reschedule may be shown as though approval had already been given. These limits are set by `daily-production-report`, the Claude for Manufacturing skill that treats both outputs as drafts awaiting a human.